**Briefing for buyers: what a bid comparison reply contains in Claude for Manufacturing**

A buyer using the Claude for Manufacturing plugin meets two kinds of output around a supplier award: the bid comparison, which is a report, and the records behind it. The plugin's shared reply rules handle them differently.

**The comparison.** When the whole comparison is requested and the full page was written somewhere the buyer can open, the reply is a short summary. Its headline gives the provisional recommendation and the main tradeoff. Its exceptions are whatever requirements remain open before an award, and its waiting decision is the next-step question. The summary carries no tables, logs or methods. An exception or decision appears as the item and its number, with the reasoning on the page, and any figure in the summary is one the page also prints.

**The records.** A supplier bid record, a selection record and a sourcing-event row are *records*, meaning handoffs to another skill or a store; contract payloads, register rows and pulse day records belong to the same class. Skills never paste them as raw YAML or JSON, on the grounds that a buyer should not wade through 150 lines of field names to find out what happened. The buyer can still ask for the raw version and it will be printed.

Instead, the skill saves the full record where its contract says, or in a file beside the run's other outputs, and names that file. It then shows a short table of the fields a person decides on, under their contract names: the key, the status, and those of `fields_missing`, `data_complete`, `decided_by`, `decided_at`, `follows_recommendation`, `actuals_confidence`, `geometry_path`, `reading_basis` and `approval` that the record has. The table never exceeds about a dozen rows, with one row per record, or one per field for a single record.